To get contract reviews that sound like your firm and follow its approach, have Claude study how you already write. Give it your playbook, your standard template and your unacceptable terms list, and ask for a document recording your voice, tone and structure, plus directions that make Claude consult and apply that document. The first output is the review standards guide, stored in Project knowledge. The second is the project instructions, pasted into the custom instructions field of a Claude Project.